**One customer failing, or all of them?**

How many customers fail together is a useful clue when `auth.claude.com` says a refresh token can't be used now. If all of your Linked billing customers (Claude Platform OAuth, beta) are rejected at once, look at your own setup, for example an archived workspace. Also find out whether the customer's organization is suspended. With both ruled out, relink: the token expired or was used already, the connection ended, or its workspace was archived. Halt that customer's refreshes meanwhile. The error behind all these cases is `invalid_grant`, and the response doesn't distinguish them.